An engineer at a travel booking company has let a chatbot work out how much a customer loses when cancelling a flight. The answers come back slowly, the same booking sometimes gets two different amounts, and she cannot write a reliable test for the result. She wants to hear from a team that met the same trouble.

The Code with Claude session by Myrealtrip and AICX addresses her case. According to its description on claude.com, the session was to use airline refund fee calculation as a case study. The two companies were to share how they solved three problems that surfaced when a large language model (LLM) was asked to handle the math: latency, consistency and testability. Those three match her slow replies, her mismatched amounts and her missing tests. The description states that the companies solved these problems, but it does not give their method.